The Build stage of Anthropic's AI-native SDLC playbook has AI generate both tests and code, while institutional knowledge is maintained as versioned, machine-readable CLAUDE.md files and skills. In the traditional software development lifecycle (SDLC), by contrast, tests and code are handwritten and documentation comes after the main development. The playbook's Test stage replaces QA gates at stage boundaries with continuous evals woven through implementation.